**Before I ask for a PowerPoint deck on claude.ai, which Skill should I upload or configure?**

You don't have to upload or configure one. On claude.ai, Anthropic's pre-built Agent Skills are active when you create documents, and Claude uses them with no setup required. These Skills are ready-made packages of instructions and resources for PowerPoint, Excel, Word and PDF tasks, so asking for the deck is all it takes.

Uploading applies to custom Skills, the ones you write yourself. Those are added to claude.ai as zip files and need a Pro, Max, Ultra, Team or Enterprise plan with code execution enabled.